**A second call that completes a web search answer**

To let `claude-opus-5-6` finish searching after the server-tool loop reaches its iteration limit, Python code appends the response's content as an assistant message and calls the Messages API again with identical tools. The trigger is the stop reason `pause_turn`. No container ID is sent in this Anthropic Python SDK example, and Resumable Messages (beta) is not enabled.

```python
client = anthropic.Anthropic()
search = [{"type": "web_search_20250305", "name": "web_search"}]
messages = [{"role": "user", "content": "Find news about ocean mapping"}]

first = client.messages.create(
    model="claude-opus-5-6", max_tokens=4096, tools=search, messages=messages
)

if first.stop_reason == "pause_turn":
    messages.append({"role": "assistant", "content": first.content})
    second = client.messages.create(
        model="claude-opus-5-6", max_tokens=4096, tools=search, messages=messages
    )
```